**I assumed the SDK keeps retrying until the Claude API recovers, so my async jobs are safe. True?**

It gives up after a set count. The Python async tool loop tutorial (Messages API, `claude-opus-5-6`) raises the count from the default of 2:

```python
client = anthropic.Anthropic(max_retries=10)
```

Those 10 retries usually take under a minute, or longer if the API says how long to wait. If the last one fails too, or the error is one that the SDK doesn't retry, the loop ends and its cleanup stops the running work. For background work that has to outlast this, catch overload and connection errors yourself. While calls are running, send the request again, with a delay between attempts and a limit on them.